Packing means sending several items in a single Claude API request instead of one item per request. It belongs to the agent-loop efficiency levers and can help a job finish sooner. The catch is that packing changes what the model reads, so it can't be assumed to leave the answers as they were. It counts as a win only after the project's eval shows that quality held and a measurement shows that the wait fell.